A lawyer who has just opened his own practice wonders whether setting up an engagement will warn him if the other side is an existing client, and whether finished files get purged on a schedule. For the matter-workspace skill in the ai-governance-legal plugin (Anthropic's claude-for-legal repository), the answer to both is no.

The skill does not run a conflicts check. Conflicts are the practitioner's or firm's job, and the intake interview run by `/ai-governance-legal:matter-workspace new <slug>` only captures what the user declares, such as the client and counterparty.

It does not enforce retention either. Running `/ai-governance-legal:matter-workspace close <slug>` archives a matter by moving it to `matters/_archived/<slug>/` and does not delete it. Closed matters remain readable for retention and conflicts purposes, but retention policy is out of scope for the skill.